**The shell-command condition of `reach`**

The shell-command condition is one way a plugin version that is not `remote` becomes `privileged` in the `reach` field of the Claude Enterprise Plugins API. It is met when a skill or command contains shell-command syntax below its frontmatter. It is also met by text that an argument or a plugin option can turn into such a command. Claude Code can execute the command before the text goes to Claude, in the place where the member's session runs, and that place may be the member's own computer.